Two conditions in a practice profile keep an invention screen from starting in Anthropic's IP Counsel plugin. One is the text `[PLACEHOLDER]` in `~/.claude/plugins/config/claude-for-legal/ip-legal/CLAUDE.md`, which halts the work and sends the user to `/ip-legal:cold-start-interview`. The other is a profile with no patent practice, meaning trademark only or copyright only, in which case the user is told that this is the wrong tool and is routed elsewhere. Both checks are the first step of the `invention-intake` skill in the ip-legal plugin of anthropics/claude-for-legal.